New pushes and later comments don't wake up PR Steward once it has been stopped on a GitHub pull request. You can tell that a stop command worked because the Claude agent's labels disappear and a confirming comment is posted. When you want it working on that pull request again, either put the `claude-pr-steward-watching` label back or post the comment `@claude steward`.